**Finding token usage on a custom Claude Desktop deployment**

Someone on a custom, third-party (3P) deployment of Claude Desktop may want to check how many tokens have been used in Chat conversations, Cowork tasks and Code sessions. The release of 2026-07-21, v1.24012.0, gave that information a place in the app covering all three areas. It was found by opening Settings and going to the Usage page.